**Can our team combine its Agent SDK credits?**

*We have eight people on Claude Team and only two of them build agents. Can I gather everyone's monthly Agent SDK credit into one shared pot for those two?*

You can't. The monthly credit for Claude Agent SDK usage, available starting June 15, 2026, belongs to an individual account. On Team and Enterprise plans, each eligible user claims their own credit, and it can't be pooled, transferred, or shared among teammates or across the organization. Your two builders can each spend only their own credit, whatever the other six leave unused. If what they're building is shared production automation, the better fit is Claude Platform with an API key and pay-as-you-go billing.